**Common fields of a Claude Code hook handler**

A hook handler in Claude Code is the shell command, HTTP endpoint, MCP tool, LLM prompt, or agent that runs when an event's matcher matches. Five fields are accepted by handlers of every type:

- `type` is required and takes `"command"`, `"http"`, `"mcp_tool"`, `"prompt"`, or `"agent"`.
- `if` is optional and filters when the hook runs.
- `timeout` is optional and gives the seconds before canceling.
- `statusMessage` is optional and sets a custom spinner message displayed while the hook runs.
- `once` is optional, is honored only in skill frontmatter, and allows removal of the hook after a successful run.